`total_count` is absent from list responses in Anthropic's Compliance API, and there is no checksum either. A client that wants to attest that an export run is complete keeps its own log instead. That log holds the cursor the run began from, the terminal `last_id`, how many records were exported, the run timestamp, and the `request-id` of the final page. Cursors are opaque strings and must not be parsed.